An export that lists spending by person may come up with an empty email column after its Claude API version is raised to `2026-10-21`. The Claude Enterprise Analytics API's per-user cost report no longer has `actor.email` under that version, and the per-user usage report lost the same field. Pointing the export at `actor.email_address` is the correction for both reports.